**`approval_required` error**

`approval_required` is an HTTP 400 error code in the Claude API's beta Organization API. It means that turning human review off needs Anthropic's approval for the organization, and the organization doesn't have that approval. To request it, contact Anthropic support. The error's details object, `BetaApprovalRequiredErrorDetails`, includes a `field` string that names the request field needing the approval.

```
details: BetaApprovalRequiredErrorDetails
  error_code: "approval_required"
  field: string
```